`resource_arn` is a read-only String on `anthropic_beta_bedrock_agent`, the data source in the Anthropic Terraform provider that retrieves a Managed Agents agent on Amazon Bedrock. It is the ARN of the agent itself, not of an IAM role. The value never changes, and it is null for an agent that was created without one.

```hcl
data "anthropic_beta_bedrock_agent" "example" {
  agent_id = "<agent ID>"
}

output "agent_arn" {
  value = data.anthropic_beta_bedrock_agent.example.resource_arn
}
```